Kenji committed a header-generating script path to his repository's `.claude/settings.json` so teammates would inherit it, and it has no effect. He wants to know where the setting belongs.

In Claude Code v2.1.341 or later, `customHeadersHelper` runs a command that generates HTTP headers for a gateway, and its scope is user or managed settings only. Kenji can put it in `~/.claude/settings.json`, or his organization can deploy it. It is unset by default, and the value is a string: an absolute executable path or a shell command line.

```json
{
  "customHeadersHelper": "/usr/local/bin/gateway-headers.sh"
}
```

Two precedence rules can change the result. If managed settings set `ANTHROPIC_CUSTOM_HEADERS`, Claude Code ignores `customHeadersHelper` anywhere outside managed settings, so a user-level value does nothing. And a command placed in the same managed settings file or MDM policy as `forceLoginGatewayUrl` takes precedence over server-managed settings.